Moderators of a hobby forum notice that after each deploy, the bot asks them again to approve thread removals they already approved. The code prompts whenever a pending call's permission reads `ask`.

That check isn't enough after reconnecting to a paused Claude Managed Agents session (beta). A tool call that was already approved still shows an `evaluated_permission` of `ask`. Before sending another `user.tool_confirmation`, the bot should look through the session's events for its earlier confirmation, whose `tool_use_id` is the call's event ID.

Some calls need no answer at all. The bot skips a call in either of these cases:

- The call's session thread has terminated.
- The thread already shows an `agent.tool_result` or `user.custom_tool_result` for the call that the bot didn't send.

Without those checks, the bot could remove a forum thread for a call that is already closed.